**Disabled models and permission policies**

**Disabled models** is the organization-wide list in the Enterprise Admin Console that turns models off in Claude Desktop 3P. A permission policy, which holds one group's settings, can turn off more models but can't remove an entry from this list. The list applies even to a policy with its own connection. For each model in that policy that should be off, check that an entry in the list matches its model ID. Without a match, the group can still use the model.